`user-profiles-billing-2026-10-01` is the beta header for Linked billing, the feature that lets a developer bill Claude usage to a customer's own Claude organization. Linked billing is available in beta on the Claude API. The header isn't required on all traffic: only requests that send `billing_policy`, the body field that decides who pays, need it. A request with this fragment in its body needs the header:

```json
{
  "billing_policy": { "bill_to": "user_profile" }
}
```